**Telling Claude "be my tutor" feels vague. What ground rules should I give it?**

Claude Academy's AI Fluency for Students course recommends working with the AI to define its role as a learning partner, meaning a study buddy that helps you learn instead of doing the work. It suggests five requests. Ask it to always start by understanding what you are trying to learn before it helps. Request questions from it in place of direct answers. Have it check your understanding before moving to new concepts. Ask for practice problems that build on what you are studying. Finally, request that it point out connections to things you have learned before. These apply to Claude or another AI assistant you prefer.